A logistics startup keeps its shipment-tracking MCP server on an internal network and wants to reach it through a tunnel. One engineer works on Claude Platform, while a colleague has already set up a tunnel in Claude Enterprise and offers to share the login details.

MCP tunnels on Claude Platform are the feature to look at, with two conditions. First, they are in research preview, so the team has to request access at https://claude.com/form/mcp-tunnels before trying them. Second, the two products keep their credentials apart. A tunnel in Claude Enterprise has its own tunnel credentials, while the Claude Platform Tunnels API uses an access token obtained through Workload Identity Federation together with its own required headers. The engineer should request access and prepare the Claude Platform token instead of planning around the colleague's credentials.